Making life easy for users has been the aim behind one European neobank's use of AI from the start, according to the person who leads its machine learning engineering. "To do that at scale, we built agentic workflows where AI works hand-in-hand with code to solve problems," said the Machine Learning Engineering Lead of bunq, quoted in Anthropic's customer story about the bank and its use of Claude.